**How a fallback-served turn is recorded in usage**

When the requested model declines for policy reasons and server-side fallback retries on a substitute model, the Claude beta Messages API records the attempts in `usage.iterations`. Ordinary `message` entries come from a hop that declined and from the earlier tool-loop iterations of the hop that served the response. The terminal entry differs: if the returned message is a fallback hop's output, the iteration that completed it is not typed as `message`. Its token usage is reported as a `BetaFallbackMessageIterationUsage`.